**Q: What did the second example run in the single-agent-loop-kit support-desk example actually change?**

It changed one thing. The "as-tool" example run in Anthropic's GitHub repository anthropics/single-agent-loop-kit took place on 2026-10-09 with the model `claude-opus-5`. It carried out item 4 of the plan's worklist: calling the `diagnostics` subagent as a tool that returns a structured result. `diagnostics` is the subagent that reads a 900-line device log and hands back five sentences. The change was recorded as variant `v1`, on branch `as-tool-diagnostics`, commit 52251d4, and was compared with the variant named `baseline`. The person directing the run picked item 4 ahead of items 1 to 3, which had not been started when the plan was written.